`scope` in a `gcp_service_account_key` Bundle credential holds one or more OAuth scopes in a single string, separated by spaces. It is required, and so is `key`, the secret field that holds the text of a Google Cloud service account's JSON key file as a string. Both go inside `auth` in the Claude Tag API (beta, Claude Enterprise organizations only). In Python:

```python
from pathlib import Path

auth = {
    "type": "gcp_service_account_key",
    "key": Path("service-account-key.json").read_text(),
    "scope": "https://www.googleapis.com/auth/devstorage.read_only",
}
```